An auto-parts distributor runs a locked-down in-house browser that no provider's driver supports, and wants `claude-opus-5-6` to look up fitment charts through it. The browser can load pages, take screenshots and extract text, and little else.

The Python and TypeScript SDKs offer a browser toolset class in beta for this case. The developer writes a driver, which is a subclass of `BetaAbstractBrowserToolset20260801`, and overrides only the members (browser actions) that the browser supports: `navigate`, `screenshot` and `get_page_text`. She also supplies the state report method, `_browser_state` (TypeScript: `browserState`). Each member she leaves unimplemented goes to the API as disabled.

Adding hooks later changes that. Once a class overrides `execute`, the SDK counts every member as implemented and offers Claude every member that's on by default. She would then switch off the unsupported ones with `configs`.